**Choosing the parent of an agent's trace yourself**

Sometimes the span active at the time of a `query()` call is not the one you want a Claude Agent SDK run attached to. You can fix the parent context by hand: the SDK does not auto-inject trace context when the per-call environment already names one. The variable to provide is `TRACEPARENT`, shown here in Python, where `env` is merged on top of the inherited environment:

```python
options = ClaudeAgentOptions(
    env={
        # ... exporter configuration ...
        # pinned_parent is a trace context value that your code supplies.
        "TRACEPARENT": pinned_parent,
    },
)
```